**Rollout checklist: Claude Desktop for Claude for Government across a fleet**

Work through these items before members receive the app.

1. **Device policy goes first.** Push the required values: the bootstrap address, which points Claude Desktop at Claude for Government, and the settings that keep the app there. Use machine policy on Windows and a configuration profile on macOS. None of the values is a secret. When they are in place before the app, the first thing users see is the organization sign-in screen.

2. **Virtual machine support on Windows.** Some features of the app use a virtual machine, and Cowork needs the Virtual Machine Platform feature. Enable it on each Windows device and restart that device before rollout. To learn whether a hardware model can run the virtual machine, download the readiness check from the Claude for Government documentation and run it on one device.

3. **Network access.** Allow the app, and also the browsers, to reach the hosts that the Claude for Government documentation lists.

4. **Update policy.** Decide who distributes app updates.
   - If your agency does so itself, block automatic updates on the Config page, lock the setting, and add the documented profile key.
   - Otherwise, leave updates on.

5. **The Windows package.** Deploy the MSIX package machine-wide. Intune scripts and an offline installer are published by Anthropic.

6. **Later changes.** Whenever the profile changes, fully quit Claude Desktop and reopen it.